**Do approvals survive a new push?**

After someone pushes to an approved pull request, Claude Approvals compares the text of the diff with the version that was approved. Identical text means that an earlier approval can still count, unless GitHub has dismissed it. Different text means that the earlier approvals can stop counting. A team that wants some of them to carry over to the changed diff says so in its policy, `.claude/approvals.yml`, by writing the `reuse` key.